The connect form for the Asana connector in Claude Tag has two fields:

| Field | Value |
| :- | :- |
| Claude's personal access token | The personal access token from Asana |
| Allowed websites | `app.asana.com` (preset) |

The admin supplies the token, which should come from an Asana seat dedicated to Claude. The allowed website is already filled in. The form opens after clicking **Add** and selecting **Asana** under Organization settings > Claude Tag > Claude's connectors.